**Ending a linked customer's connection from Python server code**

A back end can end a customer's Linked billing connection in Claude Platform OAuth (beta) without anyone opening the Console. The server proves the app's identity with its client ID and a client assertion JWT, and sends the `connection_id` stored at linking time. All of this travels as JSON in a revocation request, posted to `https://auth.claude.com/v1/oauth/revoke`. The Anthropic Python SDK brings the `httpx2` package, which can make the call.

```python
import httpx2

assertion_jwt = "YOUR_CLIENT_ASSERTION_JWT"

response = httpx2.post(
    "https://auth.claude.com/v1/oauth/revoke",
    json={
        "connection_id": "ocon_01HV9Z",
        "client_id": "clid_01ABcDeFgHiJkLmNoPqRsTuV",
        "client_assertion_type": "urn:ietf:params:oauth:client-assertion-type:jwt-bearer",
        "client_assertion": assertion_jwt,
    },
    timeout=10,
)
if not response.is_success:
    raise RuntimeError(f"Revoke failed: {response.status_code} {response.text}")
```